**Q: If my Claude Managed Agents session hits its budget while async tools are running, everything shuts down, scripts included, right?**

Don't count on that. The budget causes what async tools (beta) call a stop, and so do a refusal and many errors. A stop halts the agent, but it usually leaves the agent's scripts open. Scripts are the short programs that the agent writes to call tools, and Anthropic's servers run them. A script remains open until the server ends it, or until its code has completed and none of its calls still lacks a result. A halted agent therefore doesn't tell you that its scripts have ended.